**`--strict-mcp-config` in Claude Code 2.1.153**

`--strict-mcp-config` is a Claude Code command-line flag concerning MCP server configuration. Version 2.1.153 changed how it treats agent definitions that are passed explicitly, through `--agents` or the SDK `agents` option: it no longer strips their inline `mcpServers`. The same version also began surfacing a visible warning when a subagent's MCP servers are blocked.